"Building Effective Human Agent Teams (Beta)", a Claude Academy course, is aimed at team leads and innovators. It assumes that the learner's organization already uses AI in single-player mode, meaning that people ask AI to help with tasks as an assistant, and that the organization wants to make the jump to multiplayer AI, in which humans and agents form a team. Learners do not need a technical background to take it.